At a university research office, staff already reach Claude through the institution's central login. The systems administrator wants that same login, and the groups he maintains in it, to carry over to a document tool that Claude connects to. Single sign-on hasn't been turned on for that tool yet.

IdP-managed auth fits this goal. It is a generally available option of Enterprise-managed auth for Claude connectors on Team and Enterprise plans, in which the identity provider (IdP) signs the user into the connector. It requires single sign-on (SSO) to be enabled on both Claude and the connector, so he has to enable SSO on the document tool first. With both in place, the IdP signs each user in, and their identity is inherited from their existing identity provider groups and roles.